**Inputs and return value of `vaults.create` (Claude Managed Agents, Ruby)**

`client.beta.vaults.create` accepts a `display_name:` string and a `metadata:` hash, and it gives back a vault object. A vault is the container in which Claude Managed Agents keeps credentials for MCP servers. In the Ruby call below, the display name is `"Alice"` and the metadata records an `external_user_id`. The returned object's `id` starts with `vlt_`, in the style of `"vlt_01ABC..."`.

```ruby
vault = client.beta.vaults.create(
  display_name: "Alice",
  metadata: {external_user_id: "usr_abc123"}
)
puts vault.id # "vlt_01ABC..."
```